**Q: Which imports do I need in the Anthropic Python SDK for a batch that asks Claude Opus 5.5 for a manual-length answer?**

Import both types from the beta modules, since extended output (up to 300,000 output tokens, Message Batches API only) is in beta. `Request` lives in `anthropic.types.beta.messages.batch_create_params`, and `MessageCreateParamsNonStreaming` lives in `anthropic.types.beta.message_create_params`. Create the batch through `client.beta.messages.batches.create` and name the header in `betas`:

```python
import anthropic
from anthropic.types.beta.message_create_params import MessageCreateParamsNonStreaming
from anthropic.types.beta.messages.batch_create_params import Request

client = anthropic.Anthropic()

message_batch = client.beta.messages.batches.create(
    betas=["output-300k-2026-03-24"],
    requests=[
        Request(
            custom_id="long-form-request",
            params=MessageCreateParamsNonStreaming(
                model="claude-opus-5-5",
                max_tokens=300_000,
                messages=[
                    {
                        "role": "user",
                        "content": "Write a complete manual on database indexing.",
                    }
                ],
            ),
        ),
    ],
)
print(message_batch)
```

Don't swap in Claude Opus 5.6 or Claude Sonnet 5.6, where requests above 128,000 output tokens fail despite the header.